`name`, `base`, and `overrides` are the three fields of a custom Claude Code theme file, and each is optional. `name` is a string used as the display label in `/theme`; it defaults to the filename slug (the filename without `.json`). `base` is a string naming the built-in preset the theme starts from. `overrides` is an object that maps color token names to color values, and tokens it omits fall through to the base preset.

```json
{
  "name": "Dracula",
  "base": "dark",
  "overrides": {
    "claude": "#bd93f9",
    "error": "#ff5555",
    "success": "#50fa7b"
  }
}
```